A car owner's manual app labels its answers "see pages 1–2," yet drivers find nothing relevant on page 2. The developer copied both page values from Claude's citation straight into the label.

Citations of PDF documents on the Claude API have type `page_location`, and the end value is exclusive:

```json
{
  "type": "page_location",
  "cited_text": "The exact text being cited",
  "document_index": 0,
  "document_title": "Document Title",
  "start_page_number": 1,
  "end_page_number": 2
}
```

`start_page_number` is 1-indexed, so 1 is the first page. An `end_page_number` of 2 means the range stops before page 2, and the label should read "see page 1." Subtracting one from the end value gives the last page cited. The remaining fields supply the quoted passage (`cited_text`) and identify the manual (`document_index`, `document_title`).